**What wire format does MCP use, and what does a request look like?**

Every message exchanged between Model Context Protocol (MCP) clients and servers MUST follow the JSON-RPC 2.0 specification. In MCP specification version 2026-07-28, a request travels from the client to the server and initiates an operation. Its shape, in TypeScript type notation, is:

```typescript
{
  jsonrpc: "2.0";
  id: string | number;
  method: string;
  params?: {
    [key: string]: unknown;
  };
}
```

The `jsonrpc` field holds the literal `"2.0"`, and `method` is a string. The `params` object is optional and has string keys. The `id` is required and has to be a string or an integer, never `null`. The server's reply is a response that contains either the result of the operation or an error.